A policy researcher who uses a screen reader wanted a sense of her whole deck before a briefing. She switched to the view that lays out every slide at once and heard nothing at all.

That silence is expected. In Claude Slides, the presentation template for Claude artifacts on all plans, the "Canvas" view shows every slide together but gives a screen reader nothing to read. For an overview, she should use the list of slide thumbnails. Pressing F6 moves through the editor's areas until she reaches the list. There, the Left and Right arrow keys step from slide to slide and show each one in the editor, Home and End go to the first and last slide, and Return (Enter on Windows) moves onto the one she wants. Delete or Backspace on a thumbnail deletes that slide right away.